Graduate students rely on a literature review agent that searches the web at length. Its developer is about to switch on a beta that lets one turn span several requests and wonders whether the existing code for paused searches can stay as it is.

It needs to change. The beta is Resumable Messages on the Claude Messages API. The pause is `stop_reason: "pause_turn"`, returned when the server-side loop running server tools such as web search reaches its iteration limit.

Without the beta, the agent continues by sending the response's `content` back as an `assistant` message. Once a request enables Resumable Messages, the way to continue a `pause_turn` response is its resumption token. A continuation request that enables Resumable Messages and carries no token can return a 400 error, so the developer updates the pause handler to pass the token before turning the beta on.